**Why won't the error body tell me what's wrong? All my pod logs is a 401 from Anthropic's federated token exchange.**

That response is opaque, so parsing it further won't help. When a Workload Identity Federation (WIF) exchange fails, meaning Anthropic declined to trade your Kubernetes service account token for a Claude API access token, you can get a `401` with error type `authentication_error` and only the message `Authentication failed`.

The deny reason appears in the Claude Console instead. Open the authentication history page at `https://platform.claude.com/keys/workload-identity?tab=history` and read why the exchange was rejected. For a self-managed Kubernetes cluster, keep one suspect in mind while you look: the most common cause on the Kubernetes side is a mismatch in the JWKS, the keys Anthropic uses to validate token signatures.